# How to Connect a Claude Managed Agents Agent to an MCP Server

Claude Managed Agents is Anthropic's hosted agent harness, in which Anthropic runs the agent loop and a sandboxed container. An agent can call tools on remote MCP servers. Setup has three steps.

**1. Check how the server is reached.** Remote servers are contacted over HTTP using the streamable HTTP transport. A server that speaks only the deprecated SSE transport still works, because the platform falls back to it automatically. A private server is reached through MCP tunnels, which are a limited research preview, so you must request access.

**2. Declare the server on the agent.** The declaration has this shape:

```
mcp_servers:[{type:"url", name, url}]
```

Add a `mcp_toolset` tool entry whose `mcp_server_name` refers to that server. The pairing runs both ways: each server needs a toolset entry, and each toolset entry needs a server. One agent can declare at most 20 servers.

**3. Supply credentials through a vault.** A vault stores third-party credentials that sessions reference by ID. The credential's `mcp_server_url` has to point at the same server as the agent's `mcp_servers[].url`. The two URLs are normalized before they are compared.

For an agent URL of `https://mcp.example.com/tools`:

| Credential URL | Matches? | Reason |
|---|---|---|
| `https://MCP.example.com/tools` | Yes | Host case is ignored |
| `https://mcp.example.com/tools/` | Yes | A trailing slash is ignored |
| `https://mcp.example.com:443/tools` | Yes | A default port is ignored |
| `https://mcp.example.com:8443/tools` | No | Non-default port |
| `https://api.example.com/tools` | No | Different subdomain |
| `https://mcp.example.com/other` | No | Different path |

When no credential matches, the connection is made unauthenticated.